For bookkeeping (Buchführung), the Legistry connector gives Claude a view of a German GmbH's or UG's accounts, account sheets (Kontoblätter), item lists (Postenlisten), open items (offene Posten), bank accounts and payments. Its listing in the Claude marketplace adds one recording task to this area: Claude can capture payments from bank statements. Legistry itself makes no bank transfers.